Quick wins and growth in organizational capability are the two things a successful AI pilot delivers together, according to Anthropic. To get both, a company is advised to be careful in picking its projects, to show what AI can do across functions, and to learn rigorously from each experiment it runs. This advice introduces Chapter 03, "Step 2: Launch a pilot," of Anthropic's Enterprise AI Transformation Guide.